Lena is building two tools on the same Claude agent. One is a terminal helper where she wants to see each round of a half-minute debugging job as it happens. The other is a backend service that her team doesn't want sitting on an open connection.

Claude Managed Agents gives her two ways to read the events of a session, which is one self-contained agent run. In the Python SDK, streaming with `client.beta.sessions.events.stream(session.id)` is the right choice for live progress on something that the agent will spend more than a few seconds on, so it fits the terminal helper.

Polling with `client.beta.sessions.events.list(session.id)` does the same job by asking for the events repeatedly. It suits shorter tasks, and production code that shouldn't hold a long-lived HTTP connection, so it fits the backend service. In both cases she sends the task with `client.beta.sessions.events.send`.